People, Workflow and Integrations are three groups in the practice profile that the `/corporate-legal:customize` skill displays, in the corporate-legal plugin of Anthropic's claude-for-legal repository. People covers the deal team, board secretary, entity management owner and escalation chain. Workflow covers matter workspaces (deal rooms), the closing checklist location and the VDR (virtual data room) watcher cadence. Integrations covers the status of Box, Intralinks, Datasite, CT Corp and Slack, along with fallbacks.